To see which Workload Identity Federation (WIF) rules on Claude Platform belong to one identity provider, pass its issuer ID (`fdis_...`) as `issuer_id` to the Python SDK's `client.organization.federation.rules.list()`; leaving the argument out skips the filter. To retire a rule and read back its `id` and `archived_at`, hand its `fdrl_...` ID to `client.organization.federation.rules.archive()`. Authenticate with an OAuth token carrying `org:admin`.

```python
client = anthropic.Anthropic()

for rule in client.organization.federation.rules.list(
    issuer_id="fdis_01ABCDEFabcdef0123456789XY"
):
    print(f"{rule.id}: {rule.name}")

rule = client.organization.federation.rules.archive("fdrl_01ABCDEFabcdef0123456789XY")
print(f"archived_at: {rule.archived_at}")
```